**Q: Where did "Delete session" go in the Claude Code VS Code extension? The footer and menus look different too.**

It became "Archive session" in Claude Code 2.1.257 (September 1, 2026). Archived sessions move to a collapsible "Archived sessions" group at the bottom of the list, where an Unarchive action brings them back.

That release made other VS Code changes as well:

- A model pill in the input footer shows the current model and opens the model picker, which has an Effort row and a "More models" page.
- The command menu gained output style selection, custom styles included.
- The action menu lists slash commands in a filterable "Slash commands" dialog instead of inline, and picking one runs it.